Xero's ready-made 1099 summary may be unavailable, or it may need a cross-check. For either case, the tax-season-organizer skill in Anthropic's small-business plugin has Claude work out contractor payments from the paid bills themselves, leaving out anything coded to goods, refunds or transfers. The bills are grouped by `contact.name`, limited to status `PAID`, and fetched with `include_line_items=true`. The Xero tool for this year-end read is `get_bills`.